A podcast hosting service runs a background worker that asks Claude to draft show notes. The developer wants the worker to have an identity that belongs to no person, and she wants to create that identity from a script.

On Claude Platform this is a service account, part of Workload Identity Federation (WIF). A service account is the non-human identity that a federated token acts as, and its ID starts with `svac_`. She creates it through the Admin API, authenticated with an `org:admin` OAuth token, and sets `organization_role` to `developer`. In the Python SDK:

```python
client = anthropic.Anthropic()

service_account = client.organization.service_accounts.create(
    name="inference-worker", organization_role="developer"
)
```

A federation rule, which binds an identity provider to a service account, can then target the new account so that the worker's tokens act as it.